Letting a token expire does not free its place on an MCP tunnel in Claude Enterprise; revoking it does. A 1-day setup token that lapsed last month and was never revoked is still in the count, and the same holds for a lapsed connect token. These counts are measured against two per-tunnel maximums: 20 for connect tokens and 20 for setup tokens.